A request for an "Error message when payment fails" beats a bare request for an "error message", since it pins down the context. Describing the brand voice, for instance "We're professional but warm", helps with matching tone. How the end user feels matters too: errors call for empathy, whereas success messages have room to celebrate. These are the three tips offered to users of ux-copy, the interface-writing skill in Anthropic's Design plugin.